**Why an allowlisted link alone isn't enough in Claude**

Getting a link to open from an MCP App with no confirmation step takes more than listing the destination as trusted. The user must also have just acted in the app, for instance by clicking a button. A connector in the Connectors Directory therefore allowlists its destinations and also ties every `ui/open-link` request to a real gesture, and that combination is what bypasses Claude's **Open external link** modal.